Predicting which word comes next, based on the text that precedes it in a document, is the first thing an autoregressive language model such as the one underlying Claude is trained to do. The material for this stage is a large body of text without labels. This initial stage of training is known as pretraining.